A test engineer, Yuki, wants her unit tests for a support-ticket summarizer to run without touching the network. The summarizer calls Claude through a very early copy of the Anthropic TypeScript SDK, and her tests currently overwrite a global function before each run and restore it afterwards, which breaks whenever tests overlap.

The client can take her replacement directly. Version 0.5.4 of anthropic-sdk-typescript, released on 2023-07-11, added client support for passing a custom `fetch` function, the function that makes HTTP requests. On 0.5.4 or later, Yuki writes a stand-in `fetch` that returns canned responses and passes it to the client used in the tests. The global function stays untouched, and her production code keeps using a client without the stand-in.